Suppose someone downloads three files in one go from the sandbox of a chat that a colleague shared, using a Claude app. The Compliance API activity feed shows one entry for that, not three. The same kind of entry appears when the chat is the person's own, or when Claude exports a file to external storage. All of these carry the type `claude_file_exported`. Fetching a file by its file ID is not counted there, so look under `claude_file_viewed` for those downloads.